**I'm wiring up a "Share Screen" button in my Zoom Video SDK for Web app. I assume I can just call `startShareScreen` on click without checking anything beforehand, right?**

Not quite. The screen share guide in the Zoom plugin (anthropics/knowledge-work-plugins repository) advises checking privileges first, with `getSharePrivilege()` and `isShareLocked()`, before attempting to share. A share privilege is the host's setting for who may share. The host can set it to `SharePrivilege.Unlocked` (anyone can share), `SharePrivilege.Locked` (only the host can share) or `SharePrivilege.OneParticipant` (one at a time), and can also lock sharing with `lockShare(true)`. Reading the current privilege looks like this:

```javascript
const stream = client.getMediaStream();
const privilege = stream.getSharePrivilege();
```

Call `startShareScreen` after both checks. When the host changes share settings, the `share-privilege-change` event fires with a `{ privilege }` payload.